Trust and reliability were the number-one barrier to AI adoption for 79% of scientists, even though 91% said they wanted more AI in their research. The people behind those numbers were researchers interviewed across chemistry, physics, biology, and computational fields. Both percentages are findings of Anthropic's own internal research, and they appear in the foreword to the Claude Science product guide.